An aquarium supply store's care-guide agent used to read a filter maker's manuals without trouble. The maker has since moved them to a new domain and forwards the old links there, and the fetches now fail even though the old address is still approved.

The forwarding is the cause. In Claude Managed Agents (beta header `managed-agents-2026-04-01`), when the organization sets allowed or blocked domains for web fetch on the Claude Console's Capabilities page, a URL has to pass the organization's list and the agent's per-tool lists. Any URL that a redirect leads to faces the same check. An approved starting link therefore gives no passage to an unapproved destination, and `web_fetch` returns an error result to the agent.

To restore access, make sure the new domain passes both levels: the organization's web fetch list and the `allowed_domains` or `blocked_domains` on the agent's `web_fetch` entry.